**Auto-fix pull requests under HIPAA or without the Code tab**

The **Auto-fix pull requests** switch (Claude Desktop, **Settings** > **Claude Code**) works differently under two organization setups. If the organization is set up for HIPAA, Cowork project threads follow their pull requests only once the user has turned the switch on, or when the user asks. If the organization has turned off the Code tab, the switch isn't there at all, but the user can ask Claude in the thread to stop. Both cases assume Claude Desktop with the organization's own model provider, the project coordinator on, and the GitHub connector set up.